`api-account-permission-planning` is one of the skills included in API Connections - Automations.app, a Claude marketplace plugin from Automations.app. The skill produces designs for three things that API reports depend on. The first is authorization from a workspace to an account or property, the second is multi-account selection, and the third is immediate revocation checks.